Feedback from implementing Tasks in the Model Context Protocol (MCP), an ambiguity found in it, and a proposed change to its lifecycle all feed the same effort: making the `io.modelcontextprotocol/tasks` extension for durable asynchronous execution stable and moving it into the core protocol. Gathering that feedback, settling those ambiguities and weighing those proposals fall to the MCP Tasks and Events Working Group.